While preparing a rollout, a network administrator named Luis is surprised to learn that the Claude app still reports to Anthropic, since he expected traffic to go to the company's cloud provider. The firm uses Claude Desktop on third-party (3P), in which all model inference is routed through a provider the organization configures.

That reporting is telemetry, which is distinct from inference. By default, Claude Desktop on 3P sends crash reports and product analytics to Anthropic. Neither prompts nor responses are included in it. If Luis wants it off, he can disable it fully through managed configuration.

Inference is a separate matter. How data is handled at the inference endpoint depends on the provider the organization configures, so switching off telemetry does not answer that question. Luis has to look at his chosen provider for it.